**Moving to a new bucket so Transcripts can arrive**

Changing buckets is the only route to Transcripts and Safety Cases when your current Enterprise Frontier Safeguards (EFS, beta) bucket on Claude Platform can't accept them. After the change, choose the new bucket in two settings: **Sealed Safety Data storage** and **Safety Case and Transcript storage**. To know whether you need the move, read the names of the roles that let Anthropic reach the bucket. A fixed name like `anthropic-efs-ingest` means that you do, while names beginning with `anthropic-efs-<RoleDigest>-` mean that the bucket already qualifies.